**Checking a pinned model against the list**

A recipe-scaling app pinned `claude-sonnet-4-6` some time ago. Its developer now wants an agent that farms out thousands of recipe conversions to other agents, and wonders whether that forces a model change.

That job suits workflow runs in Claude Managed Agents (beta, header `managed-agents-2026-04-01`), where a program the agent writes runs many agents and combines their results. The supported models are:

- `claude-fable-5-2`, `claude-fable-5-1`, `claude-fable-5`
- `claude-mythos-5-2`, `claude-mythos-5-1`, `claude-mythos-5`, `claude-mythos-preview`
- `claude-opus-5-6`, `claude-opus-5-5`, `claude-opus-5`, `claude-opus-4-8`, `claude-opus-4-7`, `claude-opus-4-6`, `claude-opus-4-5-20251101`
- `claude-sonnet-5-6`, `claude-sonnet-5-5`, `claude-sonnet-5`, `claude-sonnet-4-6`
- `claude-haiku-5-5`, `claude-haiku-4-5-20251001`

Because `claude-sonnet-4-6` appears on the list, the app can keep its pinned model.